Restaurant owners upload menus to a translation tool that runs Claude Haiku 4.5 for dish names and Claude Sonnet 4.6 for descriptions. The maintainer wonders whether the two models compete for capacity and how much each allows.

They don't compete. Claude Opus 5, Claude Opus 4.x, Claude Sonnet 5, Claude Sonnet 4.6 and Claude Haiku 4.5 each hold a separate set of Claude API limits on requests per minute (RPM), input tokens per minute (ITPM) and output tokens per minute (OTPM). The numbers match across them:

- Start tier: 1,000 RPM, 2,000,000 ITPM, 400,000 OTPM
- Build tier: 5,000 RPM, 5,000,000 ITPM, 1,000,000 OTPM
- Scale tier: 10,000 RPM, 10,000,000 ITPM, 2,000,000 OTPM

"Claude Opus 4.x" is a single shared group covering Claude Opus 4.8, 4.7, 4.6 and 4.5. Claude Opus 4.5 is deprecated on the Claude API.